# Questions and answers: LlamaIndex notebooks in the Claude Cookbooks

**What is LlamaIndex?**
It is a data framework intended for LLM-based applications that benefit from context augmentation. The GitHub repository `run-llama/llama_index` holds its code.

**Where are the Claude notebooks for it?**
They are in the `third_party/LlamaIndex` folder of the Claude Cookbooks repository, `anthropics/claude-cookbooks`.

**Which notebook covers an agent that uses tools?**
That is `ReAct_Agent.ipynb`. The LlamaIndex class that it teaches is `ReActAgent`, and it covers both Tools and QueryEngine Tools.

**What should a developer read when a user's question is complex and reaches across several documents?**
The notebook listed as `SubQuestion_Query_Engine` handles this case. It shows how to answer complex user queries spanning multiple documents with LlamaIndex's `SubQuestionQueryEngine`.

**Is there a notebook for multi-modal work?**
Yes. Developers building multi-modal applications using LlamaIndex are served by `Multi_Modal.ipynb`.

**Which class goes with which notebook?**
`ReActAgent` belongs to `ReAct_Agent.ipynb`, and `SubQuestionQueryEngine` belongs to `SubQuestion_Query_Engine`. The class names are written without underscores, while the notebook names separate their words with underscores.

**What does a developer need before starting?**
The Claude Cookbooks call for a Claude API key to make the most of the examples. For people new to the Claude API, they recommend beginning with the Claude API Fundamentals course at https://github.com/anthropics/courses/tree/master/anthropic_api_fundamentals.